**Settings > Capabilities > Credentials** is the place in Claude to replace or remove an API key you saved for a site that a Claude Science plugin uses. Removing a key there doesn't cancel it at the service that issued it. The key stays valid at the site until you go to that site and revoke it.